# Troubleshooting Claude Code: a disabled organization despite an active subscription

**Symptom**

```text
Your ANTHROPIC_API_KEY belongs to a disabled organization · Unset the environment variable to use your subscription instead
```

**Cause**

The API rejected the request because the credential Claude Code sent belongs to an organization that has been disabled. A message that starts with `Your ANTHROPIC_API_KEY` points to that environment variable, which may hold an old key from a previous employer or project. (A message that starts with `API Error: 400` points to other credentials, such as your saved login or an `apiKeyHelper` key.)

An active subscription doesn't prevent this. When `ANTHROPIC_API_KEY` is exported in a shell profile or loaded from `.env`, Claude Code's requests can use that key in place of the subscription.

**Fix for the current shell**

On macOS or Linux:

```bash
unset ANTHROPIC_API_KEY
claude
```

In Windows PowerShell:

```powershell
Remove-Item Env:ANTHROPIC_API_KEY
claude
```

Then run `/status` inside Claude Code to see which authentication method is active.

**Making the fix permanent**

Look in `~/.zshrc`, `~/.bashrc` or `~/.profile` for `export ANTHROPIC_API_KEY=...` lines and delete them. On Windows, inspect the PowerShell profile at `$PROFILE` and your User environment variables.

**If the same message returns**

Remove `ANTHROPIC_API_KEY` from any `.env` file you load and from the `env` block in your Claude Code settings files.